Fine-grained tool streaming concerns the JSON input that Claude produces for a tool call. On Claude Platform, the feature streams that tool input JSON without server-side buffering, and its purpose is lower latency. In a Messages API stream, tool input arrives in `content_block_delta` events of type `input_json_delta`, each holding a `partial_json` string. A developer who streams tool use and wants that input with less delay can turn to this feature.